**I write Rust and my teammate writes PHP. Do we have to port the Python async tools example by hand?**

Neither of you does. The Claude docs tutorial "Build an async tool loop", which covers async tools on the Messages API (slow tool calls whose results you send later), has its program in Python, TypeScript, C#, Go, Java, PHP, Ruby and Rust. For a language other than Python, add a parameter to the tutorial's URL:

```
?sdk_languages=rust
?sdk_languages=php
```

The accepted values are `typescript`, `csharp`, `go`, `java`, `php`, `ruby` and `rust`. The program comes in five parts, which go in one file in order. These programs skip progress updates, later user messages and server tool cases, and you add the `failed` result for errors in your own tools.